So that an owner never has to repeat a correction, each edit made to drafted sales outreach is fed into the shared voice profile that guides later writing. The review itself consists of a complete read of the first message and a skim of how the follow-ups are shaped. Owners lacking a mail connector receive drafts only, laid out so they can be pasted wherever needed. That is the review process in the outreach step of the grow-pipeline skill, which belongs to Anthropic's Small Business plugin.